**Choosing a read endpoint for Plugin versions (Claude API)**

The Claude API's organization endpoints offer three `GET` operations for reading the versions of a Plugin. In the paths below, `{plugin_id}` stands for the Plugin and `{version}` selects one of its versions.

*Do you want to see which versions the Plugin has?* Use List Plugin Versions. Results are ordered from the newest version to the oldest.

```
GET /v1/organizations/plugins/{plugin_id}/versions
```

*Do you want one version and already know its ID?* Use Get Plugin Version, which retrieves that single version.

```
GET /v1/organizations/plugins/{plugin_id}/versions/{version}
```

*Do you want only the most recent version?* Get Plugin Version covers this case too, because retrieving the Plugin's newest version is its other use. Listing the versions is an alternative, since the newest one comes first there.

*Do you want the archive itself?* Use Download Plugin Version Archive, whose path is the Get Plugin Version path with `/content` appended. It delivers the `.zip` archive of one version, exactly as stored.

```
GET /v1/organizations/plugins/{plugin_id}/versions/{version}/content
```

*Does the Plugin you are downloading come from a member's personal plugin marketplace?* The download endpoint carries a notice for that case: such downloads can be recorded on the Compliance API activity feed.

The three paths grow more specific one segment at a time. Ending at `/versions` addresses the whole newest-first list, adding `/{version}` addresses a single version, and adding `/content` addresses that version's stored `.zip` archive.